# Glossary for memory in self-hosted Managed Agents sandboxes

**Memory store.** A collection of memories attached to a Claude Managed Agents (beta) session through `resources`. The agent sees each store as a directory of files under `/mnt/memory/`.

**Worker.** The process you run in a self-hosted environment. It downloads each store into the sandbox and syncs the agent's changes back.

**`access: "read_only"`.** The attachment mode for a store that the agent should consult but leave alone. Nothing in that store's directory is ever uploaded by the worker, and the `write` and `edit` tools reject changes inside it. The mode does not lock the files on disk: `bash`, or a custom tool or MCP server served from the sandbox, can still alter the local copy.

**`access: "read_write"`.** The mode in which the agent's changes are uploaded, and in which the worker resolves conflicts.

**Conflict.** The state of a memory that was changed in two places, the store and the sandbox, since the previous sync. Removing a memory qualifies as changing it, so an edit on one side and a deletion on the other is a conflict too.

**Zero data retention (ZDR) status.** Not eligible. Self-hosted Managed Agents under Legacy ZDR is the one exception.

**Session transcript.** Part of a stateful resource. A transcript stays until you delete it.

**HIPAA status.** Not eligible, for every Managed Agents sub-feature, which includes memory stores in self-hosted sandboxes.

**Covered endpoints.** The ZDR and HIPAA statuses above apply to three endpoints: `/v1/agents`, `/v1/sessions` and `/v1/environments`.